Calling the Anthropic Admin API with curl takes more than authentication: each request under `/v1/organizations/*` also has to state an API version. The version, for example `2026-10-21`, travels in the `anthropic-version` header. Below, an `org:admin` OAuth token is sent as a bearer credential to list the organization's rate limits, with the version header alongside it.

```bash
curl https://api.anthropic.com/v1/organizations/rate_limits \
  -H "authorization: Bearer $ANTHROPIC_AUTH_TOKEN" \
  -H "anthropic-version: 2026-10-21"
```